**Identically labeled buttons in a Claude Code mod test**

Two buttons with matching labels and no `key` prop end up with the same key in a Claude Code mod's drawing, because the label serves as the key for both. A mod test that passes that key to `press` then matches several buttons instead of one and gets the message `key each once`. Any drawing with more than one button under the passed key produces it. Giving each button its own `key` is the remedy.